Felix wants his TypeScript writing assistant to cut Claude off mid-essay. He loops directly over `query(...)`, so he holds no reference to anything he could tell to stop.

The TypeScript Agent SDK supports interruption through streaming input. He passes an async generator of user messages as `prompt`, stores the `Query` object that `query()` returns, iterates it with `for await`, and calls `interrupt()` on it. Here `messages()` is his generator, and the interrupt fires three seconds after the first `init` message:

```typescript
const conversation = query({ prompt: messages() });

let responses = 0;
for await (const message of conversation) {
  if (message.type === "system" && message.subtype === "init" && responses === 0) {
    setTimeout(async () => {
      await conversation.interrupt();
    }, 3000);
  } else if (message.type === "result") {
    responses += 1;
  }
}
```

The interrupted response ends with an `error_during_execution` result. If it is the last response, the loop then throws, so `try`/`catch` applies.